The founder of an issue-tracking startup assumes that programmers account for most of the use of her Claude integration, while her co-founder believes people in other Claude apps use it more. They want numbers to settle where their users actually are.

Claude's connector observability dashboard breaks down usage by product. For a connector published in Claude's directory, it compares tool calls across Claude, Claude Code, Cowork and more, so that connector owners can understand where users are engaging. Connectors are built on the Model Context Protocol (MCP). By setting the tool calls from Claude Code beside those from Claude and Cowork, the two founders can see which product their connector is used in most. Anthropic announced the dashboard on June 8, 2026 as a public beta, for Admins or Owners on a Team or Enterprise plan.